# Help desk reply: "Please give my team access to Dana's plugin"

Thanks for the request. We cannot grant this access through the Claude Enterprise Plugins API, and the reason is who owns the plugin.

Dana's plugin has `owner.type` set to `user`, so it lives in her personal marketplace. Access to a member-owned plugin is decided by its shares. Our tooling can read them with `GET /v1/organizations/plugins/{plugin_id}/shares`, but the API cannot add, change or remove one. Dana manages them herself in claude.ai, where she can share with every member, with a group, or with named members.

You mentioned that our inventory already lists a share to your group. A listed share is not proof of access. When the organization has turned off a kind of sharing in its claude.ai settings, shares of that kind remain in the list but give no one access while the setting is off. The list does not indicate whether that is the case, so we will look at the organization's settings in claude.ai.

Organization-owned plugins (`owner.type` of `organization`) follow a different mechanism, installation settings, which we can set through the API for the whole organization or for one group. If your team needs one of those plugins, tell us which `installation_preference` value fits:

| Value | Installed for members? | What a member can do |
| --- | --- | --- |
| `required` | Yes | Cannot remove it |
| `auto_install` | Yes | Can remove it |
| `available` | Not until requested | Can install it on request |
| `not_available` | The plugin is hidden | Does not see it |